**I assume the "want a quick draft first?" question in k12-lesson-plan-creation uses up one of the two clarifying questions Claude is allowed. Is that right?**

It doesn't. Anthropic's k12-lesson-plan-creation skill treats the draft offer, which lets the teacher pick between a quick draft and the full packet, as a separate question outside the limit of 2. Claude is instructed to send the clarifying questions and the offer together in one structured-question round. If the request needs no clarification, the offer goes out by itself. The skill allows a second round of questions in only one case: the teacher's answers still leave it unclear what the lesson teaches.